A developer on a touring theatre company's staff keeps an inventory of everything the team connects to Claude. A colleague has proposed adding hotel search, and the developer needs the exact names of the tools it brings so that the inventory entry is accurate.

The proposed addition is the trivago MCP server, from the Trivago listing in the Claude marketplace. It lets users search for hotels and other accommodations by travel dates and location, and it returns options with prices from multiple booking sites. The listing names three tools:

- `trivago-accommodation-radius-search`
- `trivago-accommodation-search`
- `trivago-destination-price-trends`

All three names begin with `trivago-`. Two of them end in `-search`, and the third ends in `-price-trends`. The developer can copy these names into the inventory as written and record the listing's address, https://claude.com/marketplace/plugins/trivago, beside them.